Final rules are frequently stayed, enjoined, delayed or rescinded after publication, so a proposed policy redraft built on an unconfirmed rule needs a visible warning. When Claude cannot confirm a rule's status, it is told to mark each effective or compliance date with `[effective date per published rule — status unverified]` and to put a notice above the work-product header. That notice tells the reader to hold off applying the redraft until the Federal Register docket or outside counsel confirms the status. It is the `⚠️ RULE STATUS UNVERIFIED` banner of `/regulatory-legal:policy-redraft`, a skill in Anthropic's claude-for-legal repository.